# Design note: one plugin repository for claude.ai members and Claude Code developers

**Context.** Our organization, on an Enterprise plan (the same applies to Team), wants one internal plugin available in claude.ai chat, in Cowork and in Claude Code.

**Decision.** We keep a single Git repository laid out as a marketplace, meaning it contains a `.claude-plugin/marketplace.json` file that lists the plugin. Organization settings on claude.ai and Claude Code managed settings both point to it. We also keep a single plugin folder rather than a chat edition and a developer edition, since each surface skips whatever components it doesn't load.

**Consequence: behavior differs by surface.** Developers who get the plugin from managed settings have every component loaded. Members who get it on their claude.ai account have the components that their surface supports. Before we describe a feature to chat-only colleagues, we check each included component against plugin feature support across platforms.

**Consequence: repository access differs by route.**

- On the claude.ai route, members need no access to the repository. Organization sync, the process that brings the repository's plugins into organization settings, reads it through our organization's GitHub or GitLab connection. Staff who never use Git need no repository permissions.
- On the managed settings route, each developer machine fetches the marketplace itself. When the Git repository is private, the fetch uses the Git credentials that machine already has, so developers' credentials must be able to read it.